**If I start a task in Kilo by Anaconda inside VS Code and then switch to the terminal, do I have to explain everything again?**

According to its Claude marketplace listing, no. Kilo by Anaconda, an AI coding agent, works in four places: VS Code, JetBrains, the CLI and Kilo Desktop. The listing says your sessions and context follow you across those tools, so you describe a task once instead of re-explaining it in each one. A task begun in VS Code is meant to carry its session over when you pick it up from the CLI, a JetBrains IDE or Kilo Desktop.